**Which Claude model do I need so the tool runner is out of beta?**

*I'd like to use the SDK tool runner, but I assumed the beta label only applied to the newest models. Would switching to an older one like Claude Opus 4.6 get me the stable version?*

No model choice removes the label. The tool runner, the helper in Anthropic's SDKs that runs your tools when Claude calls them and manages the request/response cycle, is in beta on every model. That holds for `claude-opus-4-6` and `claude-haiku-4-5-20251001` just as it does for `claude-opus-5-6` or `claude-sonnet-5-6`. The SDK naming reflects this: in Python the entry point is `client.beta.messages.tool_runner`, and in TypeScript it is `client.beta.messages.toolRunner`. Pick your model for other reasons, since each supported model has the same beta status.